Locating a contractor, finding an auto repair shop, discovering a restaurant and making plans are everyday local needs, and they are the uses suggested for the Yelp plugin for Claude. Its page in the Claude marketplace says: "Use it for everyday local needs, from finding a contractor or auto repair shop to discovering a restaurant and making plans."